`sg` and `global` are region codes in the Claude API's beta Google-managed data controls, where a user profile's encryption keys and storage buckets for Claude on Google Cloud's Agent Platform are set per region. `sg` means the `asia-southeast1` regional endpoint. `global` means the global endpoint, wherever Google serves the request. Along with `us` and `eu`, these make four regions, and Anthropic may add more.